# Questions and answers: what Claude sees when Claude Code fetches a page

**Does Claude read the page itself?**
For most pages it doesn't. In sessions that use the built-in `web-fetch` subagent, Claude passes a URL and a question through the Agent tool. The subagent calls the WebFetch tool, does the reading, and replies with an answer.

**Why did Claude skip a paragraph I can see in my browser?**
Content that Claude didn't ask about can be absent from its reply. In the terminal, `Ctrl+O` reveals both the question and the answer Claude received.

**Claude insists the page lacks something that is there. What should I do?**
Tell Claude what to look for and ask it to fetch the page again. If you prefer the raw page, ask it to use the Bash tool to run `curl` on the URL.

**I edited the page five minutes ago. Why does Claude describe the old text?**
WebFetch may be serving the copy it already holds, which it reuses for 15 minutes. The reuse period is controlled by `CLAUDE_CODE_WEBFETCH_CACHE_TTL_MS`.

**How can I tell that the subagent did the fetching?**
The sign differs by surface. A terminal session titles the permission prompt `Fetch · from the web-fetch agent`, and its `Received` line gives a size and nothing more, for example `Received 87 bytes`. VS Code displays the fetch as an **Agent** row. The Desktop app and claude.ai/code show a row that opens a subagent pane.